**Telling Claude's tickets apart from your own**

Marta, an engineering manager, is about to let Claude file Linear tickets from her team's threads. The quickest route seems to be generating a key from the Linear account she is already signed in to. She hesitates, because she wants to look back later and see which changes were hers and which were Claude's.

For the Linear connector in Claude Tag, the credential is a Linear personal API key, and it should come from a dedicated Linear seat for Claude rather than from the admin's own account. Claude's activity then shows under that seat in Linear's audit log.

Marta sets up a seat for Claude, creates the personal API key from it, and scopes the key to specific Linear teams during creation. She pastes the key into **Claude's API key** when adding Linear under **Organization settings > Claude Tag > Claude's connectors**.